**Questions and answers: what Claude might return from Databricks analyses**

These answers concern a private equity firm whose Databricks workspace is connected to Claude through Genie (plain English to SQL), Unity Catalog functions (the firm's custom calculations) and AI Search (semantic document search). The outputs described are possible results, not guaranteed formats.

*What comes back from an exit readiness question?*
After a prompt that begins "Which portfolio companies are ready for exit?", Claude might give a summary of exit-ready companies. It would show internal rate of return (IRR), money-on-invested-capital (MOIC), and valuation ranges derived from current market multiples.

*What does a deal valuation request look like?*
One example reads: "We're evaluating TechCorp acquisition (SaaS, $45M revenue, $12M EBITDA). What's a fair valuation and how much debt can we support? Include previous due diligence records in your analysis." Claude might merge results from all three components into a valuation range, a recommended capital structure and relevant precedents. Ideally its report states the range, recommends an offer price and cites what supports that recommendation.

*Can Claude address downside risk?*
A partner could ask: "If we see a 15-25% EBITDA decline across the portfolio, which companies risk covenant breaches? What actions should we take?" A likely form of answer is a breach risk analysis, organized by company and scenario.

*How detailed should a prompt be?*
Be specific about the data you are looking for. "Show me our top 20 customers by…" is the recommended replacement for a general request such as "Analyze customers".